**We're considering a campus-wide AI rollout, and a colleague told me that most of Syracuse's senior leaders actually use Claude themselves. Is that accurate?**

It is, going by Anthropic's case study on Syracuse University's Claude Enterprise deployment. Of the 139 members of the university's leadership team, 123 are active Claude users. The case study offers this figure as evidence that adoption reached the top of the organization and describes it as a signal of top-down institutional commitment. Those leaders are part of a deployment that began in October 2025, when Syracuse, a private research university in New York with more than 20,000 students, gave a Claude license to every student, faculty member and staff member.